A newsroom's tools team publishes Claude add-ons from a small HTTP script with no SDK. The developer wonders how to shape the upload, where the add-on will land, and how editors can see what changed.

The Plugins API for Claude Enterprise organizations creates plugins with `POST /v1/organizations/plugins`, and the body is `multipart/form-data` with three fields:

- `files[]` carries the content, either as a single `.zip` or `.plugin` archive or as one part for each file.
- `marketplace_id` is optional and names an organization-owned `manual` marketplace. When it is omitted, the plugin goes to the organization's library marketplace, which is created the first time it is used.
- `release_notes` is optional text of at most 5,000 characters. It appears in claude.ai's version history and is returned on the version.

The editors' change summary therefore belongs in `release_notes`.